The `dsar-response` skill in Anthropic's privacy-legal plugin lists four recurring questions for the exemption analysis of a Data Subject Access Request (DSAR). Does the record hold data about other people that must be redacted before production? Does a specific legal retention obligation block deletion? Is an active litigation hold covering this individual's data? Do backup rotation or technical-feasibility accommodations need documenting, without being used as a general excuse? The skill also requires that every exemption claimed be documented, since "we had a legal obligation" needs a citation.